A public URL with no gateway in front of it needs some other way to turn strangers away. That is the situation on the Modal tier of the Claude Cookbook recipe "Hosting your agent", which hosts a Python Claude Agent SDK agent; its Docker and Kubernetes tiers instead count on an authenticating gateway. The recipe's `modal_app.py` creates a per-deploy bearer token and hands it to the container as `AGENT_AUTH_TOKEN`:

```python
auth_token = secrets.token_urlsafe(32)
```

This token is the sole barrier on the Modal URL, so giving someone both values gives them access to the agent.